Safety exceptions, diagnostics, maintenance, EV (electric vehicle) charging and compliance are five things that a fleet's users can follow from inside Claude, according to one listing in the Claude marketplace on claude.com. That listing adds vehicle monitoring and the analysis of trips and driver behavior, all across a fleet in MyGeotab. The plugin it describes is MyGeotab MCP.